**Folders, photos, and oversized batches when Claude sends to an app**

A batch of files whose combined size is too big can still reach a connected app if you tell Claude to send each file separately. A folder cannot be sent, because Claude handles only files. An attached photo might arrive as a reduced copy of the original. All three points apply to the sending side of file transfers with connectors, which is in beta.